**claude.ai is showing a scan retry for my plugin. Can I pick which version it scans?**

No, the target is fixed. When claude.ai offers a retry of a plugin's content scan, it scans the waiting version. If the plugin has no waiting version, it scans the served version, the one that members get. Every other version is out of its reach, including a release pipeline's new build.

To get such files scanned again, there is one other way. For an organization-owned plugin in a `manual` marketplace, upload the same files through the Plugins API as a new version, which gets its own scan. Contact support if that is not open to you either.